**I'd love my coding agent to call MCP servers through mcpdo. Do I have to write all the instructions for that myself?**

You don't. The `@modelcontextprotocol/inspector` package ships an agent skill that teaches a coding agent to drive `mcpdo`, its experimental connection client. The connections that the agent holds then extend its toolset. The skill also covers two moments where a command returns before the work is done: the agent learns to relay sign-in URLs to whoever will sign in, and to answer parked elicitations, which are mid-call server questions waiting on the daemon. One way to install the skill is:

```bash
npx skills add modelcontextprotocol/inspector --skill mcpdo
```